At the end of each term, a university lab's IT assistant, Wen, clears graduating students out of the lab's workspace. He has been copying each student's ID into a spreadsheet by hand after every removal, and he would prefer the script to log who was removed from where.

The Claude API's Delete Workspace Member endpoint, `DELETE /v1/organizations/workspaces/{workspace_id}/members/{user_id}`, already hands back that information. A successful call answers with HTTP 200 and an object of three fields: `type`, plus the strings `user_id` and `workspace_id`.

```json
{
  "type": "workspace_member_deleted",
  "user_id": "user_01WxYzAbCdEfGhJkMnPqRsTu",
  "workspace_id": "wrkspc_01AbCdEfGhJkLmNpQrStUvWx"
}
```

Wen's script can read `user_id` and `workspace_id` from this body and write one log line per removal. The spreadsheet step goes away, since the response names both the person and the workspace.